**`doc-changes` in html-plan**

`doc-changes` is the html-plan element that shows the size of the proposed change, like a diff stat. It goes in the page's `<header>`, after the `h1`.

```html
<doc-changes new="5" changed="4" deleted="1"></doc-changes>
```

This displays "Proposed · 10 files · +5 new · ~4 changed · −1 deleted". The numbers count files only, and an attribute whose value is zero is left out. The number of decisions is not written here, because the page counts them.